**Routing and failover across model types**

Sending AI prompts either to a locally run large language model (LLM) or to a frontier model is a routing task. Moving prompts from one model to another as a fallback, between frontier and open weight models, is a failover task. A Claude marketplace listing says that a user can ask Claude to do each of these, and the plugin it describes is ngrok.